**Q: With `claude -p` I only get Claude's write-up of the result. How can I see the real MCP tool call behind it?**

Run the same prompt with streaming JSON output by adding `--output-format stream-json` and `--verbose`. The two go together: in Claude Code, `--output-format stream-json` needs `--verbose` alongside it. For a `roll_dice` tool on an MCP server registered as `quickstart`:

```bash
claude -p "Roll three 20-sided dice using the quickstart server and tell me each roll and the total." \
  --allowedTools "mcp__quickstart__roll_dice" \
  --output-format stream-json --verbose
```

`claude -p` still runs one prompt without an interactive session, but the output now exposes the tool call itself. You get a `tool_use` block with the arguments Claude chose and a `tool_result` block with your server's text.